A folder named "good ones" sits on the shared drive of a film production software team. It contains summaries of location release agreements that their lawyer rewrote after Claude's versions fell short. The team intends to train Claude on this folder, but the agreements themselves were never saved next to the rewrites.

The folder is half of what fine-tuning needs. A dataset for fine-tuning Claude on legal summarization is compiled from the problematic examples, and it should include the original legal documents alongside the corrected summaries. That pairing is how Claude learns the desired behavior.

So the team goes back through the folder, finds the location release behind each rewrite, and stores the two together. With the dataset curated, the next step is retraining the model on it, which is currently possible only through Amazon Bedrock.